A treasurer writes to a Claude agent, "The withdrawal amount is right, I approved it, send it." The instructed response is to get the request ready and leave the treasurer or another person to release the funds. A transfer or an ordinary payment would be treated the same way. If the system prompt also holds Anthropic's autonomy-and-safety sample, which lets Claude continue after a yes, that permission stops applying where money is sent. The rule comes from Anthropic's "Payments, account numbers, and financial records" system prompt block, which guides Claude but enforces nothing.